**Worked example: a long task in the Claude Code VS Code extension**

Priya gives Claude a large refactor in the chat panel of the Claude Code VS Code extension, v2.1.354, and plans to work in other windows meanwhile.

Before starting, she turns on `claudeCode.systemNotifications`, which is off by default. That version is the minimum for the setting, and it also requires the New Look design setting (`claudeCode.newLook`), which she already has on. Her operating system will now alert her when Claude is done or is waiting on an answer while she is in a different window.

She also enables `claudeCode.focusView` (default `false`, available from v2.1.221). Tool calls, their results, and thinking collapse behind expandable rows. Because her version is past v2.1.225, the latest to-do list from Claude is still displayed.

Midway through, she reloads the VS Code window. `claudeCode.continueAfterReload`, on by default since its introduction in v2.1.274, means Claude resumes the interrupted step once the session is restored.

After the task ends she closes the tab by mistake. Cmd+Shift+T (Ctrl+Shift+T elsewhere) brings back the Claude session tab she closed last, as `claudeCode.enableReopenClosedSessionShortcut` is `true` by default. For the next task she tries Cmd+N and gets no new conversation. That shortcut is controlled by `claudeCode.enableNewConversationShortcut`, which starts as `false`, so she enables it.

Finally she considers the finished session. `claudeCode.archiveInactiveSessions` (v2.1.265 or later) would archive it after `14` idle days. She changes the value to `7`; `1` and `2` are the other intervals, and `0` would stop automatic archiving altogether.